**Q: Claude should download a form on one site and then submit it on another with `file_upload`. How do I tell it where the file landed?**

Use the optional `path` field of the `download_completed` entry. In the Claude API's browser use tool (`browser_toolset_20260801`), that entry goes in the `state_changes` array of the `browser_state` block your application returns:

```json
{
  "type": "download_completed",
  "download_id": "dl-2",
  "url": "https://example.com/forms/application.pdf",
  "path": "/home/user/downloads/application.pdf"
}
```

The condition for sending `path` is that another tool in the same environment can read the file at that location. `file_upload` qualifies when it has access there, and so does the bash tool. If no such tool can reach the file, leave `path` out. The download is then identified by its `download_id` and nothing else.